**Q: I'm generating `SKILL.md` files from a web form for people building Claude Agent Skills. Which inputs must be mandatory, and what limits go on them?**

Make two inputs mandatory, because the YAML frontmatter (the metadata block in `SKILL.md`) requires both:

- `name`: at most 64 characters.
- `description`: at most 1,024 characters, and it cannot be empty.

Reject XML tags in both inputs, since neither field allows them. The `name` field has extra rules: lowercase letters, numbers and hyphens only, and no reserved words. Valid output looks like this:

```yaml
---
name: bigquery-skill
description: Looks up revenue, pipeline and usage data in BigQuery. Use when the user asks about finance, sales or product metrics.
---
```